Lucas wants to test a payment-checking agent and needs sample payments carrying signed approvals. He is unsure who should sign them, and whether to save the signing key in the database for convenience.

In the Claude Cookbook's fraud-review example for Claude Managed Agents, the Python notebook plays the "Trusted Surface" of AP2 (Agent Payments Protocol): it generates a fresh keypair on each run and attaches signed mandates, the credentials proving user authorization, to pending cases. The private key stays in local Python state and never reaches the agent, a tool result or the database. `PENDING` is a list of five transaction IDs, and `coll` is the MongoDB collection.

```python
from cryptography.hazmat.primitives import serialization
from cryptography.hazmat.primitives.asymmetric import ec

ts_private_key = ec.generate_private_key(ec.SECP256R1())
AGENT_PK = (
    ts_private_key.public_key()
    .public_bytes(serialization.Encoding.X962, serialization.PublicFormat.UncompressedPoint)
    .hex()
)
mandates = attach_mandates(coll, PENDING, agent_pk=AGENT_PK, ts_private_key=ts_private_key)
```